**I assumed "Delegation" in the AI Fluency for Students course meant handing my coursework over to the AI. Is that right?**

No. In a learning context, Claude Academy's AI Fluency for Students course gives Delegation a different meaning, with two parts. The first is maintaining problem awareness, which means keeping clear about what you are trying to learn. The second is choosing AI systems designed for education. Delegation is one of the course's 4Ds, alongside Description, Discernment and Diligence, and the lesson that applies them to studying separates using AI to do work for you from using AI to learn. If you are working through a statistics unit, for example, Delegation starts with knowing which ideas you need to understand yourself.